**Rotating `session.jwt_secret` in stages**

`session.jwt_secret` holds the Claude apps gateway's JWT signing secret and accepts an array. A staged rotation keeps existing sessions valid:

1. Set the field to an array with the old secret first and a newly generated secret last, then roll the deployment.
2. After every replica has restarted, move the new secret to the front and roll again. New tokens sign with the new secret, and old tokens still verify.
3. After every replica has restarted a second time, wait the `ttl_hours` session lifetime plus a margin, remove the old secret, and roll again.